# Decision guide: who stays on Cowork (local mode) when unified Claude is turned on

This guide is for Claude Enterprise organizations with the HIPAA configuration applied. Cowork (local mode) is Cowork running as a local session in Claude Desktop on a member's own computer. Unified Claude changes where work runs, so decide member by member before an Owner turns on the **Chat and Cowork unified** toggle.

**If a member gets unified Claude,** the tasks they start in a conversation run in the cloud. Local execution doesn't vanish entirely. When Cowork is also on for that member, a new scheduled task or a new task in an existing local project can still run on their computer.

**If a member should remain on Cowork (local mode),** three things must hold:

- Their role is set to **Custom**.
- Every custom role they have includes Cowork and leaves out **Chat and Cowork unified**. A role set to **All capabilities** or **All generally available** includes it, so neither setting works here.
- Their roles are cleared in the list that opens when the Owner turns on the toggle. That list selects the custom roles that can have **Chat and Cowork unified**, so the Owner clears these members' roles before confirming.

**Before the switch,** ask members to copy any work they need out of their task folders to a location your records policy allows. Unified Claude doesn't pause cleanup on members' computers. Claude Desktop continues to permanently delete Cowork (local mode) tasks that have been inactive for longer than `cleanupPeriodDays`, a Claude Code managed setting whose default is 30 days.